**Q: I've been an equity analyst for years and I'm careful about where numbers originate. My understanding is that the Daloopa connector for Claude only draws on SEC filings. Is that right?**

Not quite. SEC filings are one of its inputs, but Daloopa's listing on the Claude marketplace names three: SEC filings, investor presentations and "any public financial documents." The listing describes the result as high quality fundamental data, which is Daloopa's listing speaking about its own product.

For someone who checks provenance, the other detail to note is how the figures are linked. According to the listing, each data point is overlaid with a hyperlink to its source document. A number taken from an investor presentation would therefore point to that presentation, just as a number from a filing would point to the filing.